What should an agent send back after running a tool that Claude Fable 5.2 requested? Along with the tool results, it sends the model's reasoning content exactly as received, with no edits and no filtering of blocks that appear to be blank. History from before a migration is usable too: Claude Fable 5.2 reads the reasoning from prior Claude Opus 4.8 turns, so moving a live conversation to `claude-fable-5-2` preserves it. In both cases the content involved is the `thinking` blocks of the Messages API.